**Which subagents qualify for merging**

Two subagents are candidates for combining when one chains on the other's output, when both read the same data, or when most traces show them running together. In Anthropic's single-agent-loop-kit, a reference implementation that moves a router-and-subagents system toward a single agent loop, such a row carries the verdict `merge:<other>`. Rows with that verdict are handled, a single pair per change, by the file `skill/steps/02-merge.md`, titled "Step 2: Merge two subagents".